# Worked Example: A SOC 2 Audit Prep Request

This example traces one request through the `compliance-tracking` skill, part of the Operations plugin in Anthropic's repository anthropics/knowledge-work-plugins. A user writes, "Help me with SOC 2 audit prep."

**Matching the request.** The sentence contains two of the trigger phrases in the skill's description, "SOC 2" and "audit prep". The other four are "compliance", "ISO 27001", "GDPR" and "regulatory requirement". The description also covers any user who needs help tracking, preparing for or documenting compliance activities.

**Looking up the framework.** The skill describes SOC 2 as focused on service organizations and gives it five key requirements: security, availability, processing integrity, confidentiality and privacy.

**Laying out the dates.** The audit calendar, one of the skill's tracking components, holds the upcoming audit date and its deadlines. It also carries the timelines for evidence collection and any remediation deadlines, which are the dates for fixing shortfalls.

**Accounting for evidence.** Under the evidence management component, each control (a measure taken to meet a requirement) gets a record of the evidence it needs, the place where that evidence is stored and the time it was last collected.

**Choosing the deliverable.** Claude is told to produce four kinds of output: compliance status dashboards, gap analyses, audit prep checklists and evidence collection plans. The audit prep checklist matches the wording of this request most closely, and an evidence collection plan draws on the same records about evidence and dates.